A new hire at an insurance-quote comparison site reads the codebase and finds Claude API calls in two places: shell commands in CI and SDK calls in the web backend. She wonders whether one tool can do things that the other cannot, and where her next call should go.

Capability is not the dividing line. The Anthropic CLI (`ant`) and the Anthropic SDKs hit the same API, so the choice concerns where a call lives. The rule is CLI for the control plane and SDK for the data plane. The control plane covers relatively static resources such as agents and environments, handled once per deploy or ad hoc from the repo, CI or a terminal. The data plane covers sessions and events, which occur on every task or turn. A change to an agent's definition goes through `ant`, while starting a session for a visitor's quote request goes in the backend's SDK code.